**An engineer's personal plugin and a Claude Tag Bundle**

An engineer builds a plugin under their own membership and asks to have it added to a team Bundle. The beta Claude Tag API, limited to Claude Enterprise, refuses, because ownership must lie with the organization or the publisher must be Anthropic. Coming from one of Anthropic's marketplaces isn't always enough: a hidden marketplace blocks the plugin, and some need approval or the marketplace added in claude.ai beforehand. Anything withheld by content scanning is refused too. Each case ends in `400` with `plugin_not_available`.